**Anthropic Sans in MCP Apps**

Anthropic Sans is the font that Claude's host client supplies to an MCP App, an interactive interface shown in a Claude conversation. When the app runs inside Claude, the font comes at runtime through style variables, the CSS custom properties the host passes in. Local development is handled differently: developers download and install the fonts from brand.anthropic.com/typography. The Figma Community File for MCP Apps uses two typefaces, Anthropic Sans and Anthropic Serif.